Claude Fable 5.1, Claude Fable 5, Claude Opus 4.8, Claude Opus 4.7, Claude Sonnet 5 and Claude Haiku 4.5 are open to all Amazon Bedrock customers. In Claude in Amazon Bedrock, on the `bedrock-mantle` endpoint, they are requested by these IDs:

| Model | Model ID |
| --- | --- |
| Claude Fable 5.1 | `anthropic.claude-fable-5-1` |
| Claude Fable 5 | `anthropic.claude-fable-5` |
| Claude Opus 4.8 | `anthropic.claude-opus-4-8` |
| Claude Opus 4.7 | `anthropic.claude-opus-4-7` |
| Claude Sonnet 5 | `anthropic.claude-sonnet-5` |
| Claude Haiku 4.5 | `anthropic.claude-haiku-4-5` |

Amazon Bedrock sets access criteria separately for each Claude model.